**`plan` mode in the main conversation and subagent permissions**

When the main Claude Code conversation is in `plan` mode, its subagents stay in plan mode too, regardless of the `permissionMode` in their frontmatter. One exception exists: a subagent running as an agent team teammate under the agent teams rules. The value `dontAsk` still changes something in this situation. A subagent that sets it does not prompt you, so any action that plan mode would have asked you to approve is denied.

```yaml
permissionMode: dontAsk
```